A military-history museum has a kiosk app in C# and a website in TypeScript. Both should resend a declined visitor question to a backup model, and the lone developer needs to know which call path gets that treatment in each language.

The Anthropic SDK's refusal-fallback middleware, a built-in hook that runs only once registered, acts on requests sent through the beta Messages client. When Claude declines one with `stop_reason: "refusal"`, it sends the request again to a fallback model. The beta Messages client is spelled per language:

| Language | Client |
| --- | --- |
| C#, Go | `client.Beta.Messages` |
| Python, TypeScript | `client.beta.messages` |
| Java | `client.beta().messages()` |
| PHP | `$client->beta->messages` |

The kiosk therefore calls `client.Beta.Messages`, and the website calls `client.beta.messages`. If either one streams, it should expect that a refusal may be returned without a resend, even while a fallback model remains.